A plant with no connectors can still run a root cause investigation in Claude for Manufacturing, because exports are sufficient. The inputs are the NCR (nonconformance report) produced by ncr-writeup; CMMS maintenance history delivered through data-consolidate; ERP records from Oracle NetSuite or Infor M3 covering lots, material receipts, the supplier and the PO; and, from Microsoft 365, the consolidated dataset plus historian and inspection exports. The skill that draws on all of these, and whose compatibility note begins "Requires none," is root-cause-capa.